A user asked to choose among fixed options may want an answer that isn't listed, such as a different cost limit during the Claude API skill's `latency-optimize` workflow. The usual remedy is a hand-written "Other" choice, but the agent should not add one here. A free-text option is attached to each question automatically by the `AskUserQuestion` tool, so the agent only has to list the concrete choices.